Before approving a spare-parts assistant for an elevator maintenance firm, the engineering lead asks one question: is reasoning between lookups an experiment, or can it ship? The firm reaches Claude through Microsoft Foundry, and a sister company uses Google Cloud.

Thinking across tool calls, where Claude reasons between tool results in an agent loop, is marked stable in Anthropic's tutorial on the subject. It is stable on each of these platforms:

- Claude API
- Amazon Bedrock
- Amazon Bedrock (bedrock-runtime)
- Claude Platform on AWS
- Claude Models on Google Cloud (Anthropic managed)
- Claude Models on Google Cloud (Google managed)
- Microsoft Foundry

Both companies are covered, and the sister company can be on either Google Cloud variant. The tutorial also marks the feature as eligible for zero data retention (ZDR), with the note that restrictions apply to Covered Models.